eli5, a skill in the eli5 plugin of the GitHub repository anthropics/claude-plugins-community, gives Claude a one-sentence instruction about audience and format. The audience is a person with no knowledge of the topic. The format is an HTML artifact in which the pictures are big and the words are few. Its SKILL.md file words the instruction this way:

```
Explain like I'm someone who knows nothing about this topic, using a HTML artifact with big pictures and few words.
```